**We're replacing the demo tools with a build runner and a payment step. Anything to watch in what these async tools return to Claude?**

Three things. First, repeat what identifies the work in the output, error messages included. The Python async tool loop tutorial (Claude Messages API, `claude-opus-5-6`) does this by starting `run_tests` output with the package's name. Second, real output such as a build or test log can carry text from outside your control, so treat it as untrusted. The tutorial's stand-in returns only a fixed summary. Third, a payment is a risky step, as is a deploy. For tools that take such steps, follow Anthropic's guidance titled "Handle async tool output safely".